# Running the server upgrade with enough patience

A satellite-imagery labeling service has kept a long history of agent sessions, and its database has grown to tens of gigabytes. It uses self-hosted Claude Managed Agents on Kubernetes. With the backup finished, the developer needs the command that brings up release 0.20.0.

The server chart is upgraded with Helm, from the top directory of the new release's archive:

```bash
helm upgrade cma-server kubernetes/server/chart --namespace cma-server -f cma-server-values.yaml --wait
```

`cma-server-values.yaml` is the copied server values file, which must set `release: 0.20.0` at the top level or the command fails.

The new release migrates the database schema before starting the server. For a database larger than a few gigabytes, as here, the developer appends `--timeout 30m` so that Helm waits for the migration. Deployments that use autoscaling need a separate two-step procedure to start stopped servers.